Long stretches at the keyboard are normal for Tomasz, a game developer who often works with Claude past midnight and forgets to stand up. He would like a nudge to pause now and then, and some hours marked off as downtime. His sister, a novelist who also uses Claude, wants no interruptions while she drafts.

Both can have what they want. On July 9, 2026, the Claude changelog announced that users can set break reminders and quiet hours. The two settings arrived alongside Reflect, a beta monthly recap of how a person uses Claude.

Break reminders and quiet hours are both optional. Tomasz can set the reminders for his pauses and the quiet hours for his downtime. His sister can leave both unset and carry on drafting.